**An agent that authenticates to MCP servers under its own identity**

How can an agent in Claude Managed Agents on the Claude API reach an MCP server behind OAuth when you would rather not keep a secret for it? Since December 8, 2026, a beta agent identity feature has let the agent make that call as itself. You first ask for access at https://claude.com/form/workload-authorization-grants. The feature's name is workload authorization grants.